A help-desk lead is sketching a chat assistant for Zoom. It should react when a colleague types a slash command, presses a button or posts in a channel, and he asks a developer whether the package has ready-made names for these cases. Zoom's Rivet JavaScript package, `@zoom/rivet`, offers event shortcuts. The Rivet Reference Map, part of the rivet-sdk skill in the partner-built Zoom plugin in anthropics/knowledge-work-plugins, gives three of them as examples: `onSlashCommand`, `onButtonClick` and `onChannelMessagePosted`. Their names line up with his three cases.

The map shows the shortcuts beside the general event subscription pattern:

```js
client.webEventConsumer.event(eventName, handler)
```

Since the three names are offered as examples and without their arguments, the developer should check their signatures in the TypeDoc reference at https://zoom.github.io/rivet-javascript/modules.html.